Per-message effort changes come in pairs when only one turn of a Claude Sonnet 5.5 session needs deeper thinking. In an interactive session at `low` effort, the order is:

1. Add a change to `high` ahead of the user's hard problem.
2. Let Claude answer.
3. Add a change back to `low`.

The third step is needed because each change holds until another replaces it. The feature is in beta and keeps the prompt cache. It requires adaptive thinking, and it returns a 400 error under `between_tools`, the setting for running without up-front thinking.